A mock sign-in provider comes with the release of self-hosted Claude Managed Agents. Its use is trying the console, the webpage where you create agents and run sessions, on one machine. It is the alternative to the regular path, in which an administrator sets up sign-in through an identity provider with single sign-on, HTTPS, and the console's address added to the application.